**MIP labels and Security center: December 9, 2026 status**

Microsoft Purview sensitivity labels, also called MIP labels, entered the Compliance API in beta for Claude Enterprise organizations on December 9, 2026. The Activity Feed showed the labels of files that members uploaded to a chat or a project. For files in chats, the file metadata and chat messages endpoints could return the labels as well. On the same date Security center moved the other way, leaving beta for Claude Enterprise organizations.